**`~~product analytics` in the Data Analyst plugin**

`~~product analytics` is how the files of the Data Analyst plugin refer to whichever product analytics tool the user connects. The plugin, which is kept in the anthropics/knowledge-work-plugins GitHub repository, includes a single MCP server for this connector category: Amplitude. Two other products, Mixpanel and Heap, are listed in its `CONNECTORS.md` under other options rather than among the included servers.